**Aren't "executor plus advisor" and "orchestrator plus workers" just two names for the same Claude setup?**

They are different patterns, although both are multimodel strategies on Claude Platform: each pairs a lower-cost model with a frontier model so that most tokens are billed at the lower rate. What separates them is the thing that gets handed off.

With an executor and an advisor, the handoff is a hard decision, which the executor escalates to the advisor. With an orchestrator and workers, the handoff is bulk work, which the orchestrator delegates to lower-cost workers.

To tell which one you are looking at, check what passes between the models. Difficult decisions being escalated indicate executor-advisor, while large volumes of work being delegated indicate orchestrator-worker.